A pharmacy stock-reorder script written in Python posts to the Claude API with a plain HTTP library instead of the Anthropic SDK. Its author copies request timestamps into a log line and matches them by eye against the script's monitoring timeline to work out which Claude call belonged to which reorder run.

A request header does this linking. When a Claude API request is sent without the SDK, whether over raw HTTP or through another client, the `traceparent` header ties it to the application's own OpenTelemetry trace, the connected set of spans (records of individual operations) for one run. OpenTelemetry's propagator writes the header into the headers dict from the trace context of the active span:

```python
from opentelemetry.trace.propagation.tracecontext import TraceContextTextMapPropagator

TraceContextTextMapPropagator().inject(headers)  # adds traceparent for the active span
```

The call belongs inside the reorder run's span, just before the request goes out with those `headers`.